The `DeprecationWarning` tied to `isinstance(x, anthropic.Stream)` in the `anthropic` Python SDK 0.x came with a compatibility shim. The shim made that check match objects from the `client.messages.stream()` helper. In 1.x the shim and the warning are both gone, so the check returns `False` for those objects, and the `AsyncStream` version behaves the same way. The types to test instead are `anthropic.lib.streaming.MessageStream` and `AsyncMessageStream`.

```python
# x comes from client.messages.stream()
isinstance(x, anthropic.Stream)  # 1.x: False
```